An admin of a Claude Team or Enterprise organization who needs the policy, marketplaces, requests, connectors, or plugins page will find all five under one heading in Organization settings after the unified Plugins change. That heading is the Plugins group, formed from the former Plugins & skills and Connectors areas. Plugin controls and connector controls remain mostly apart, and most controls admins already use carry over. Team rollout starts November 30, 2026, with Enterprise in the weeks after.